Anthropic's growth-pulse skill, in the Small Business plugin, warns Claude against reporting CRM forecast value as revenue. A CRM holds deal values for sales that may or may not close, and the skill draws the line this way: "Deal values are hopes; invoices are facts." When both kinds of figure appear in the growth report, Claude is told to label which is which so the owner can tell forecast from revenue.